To end each recipe cleanly, a meal-kit company's generator sets `stop_sequences` on its Claude requests. Its plain requests resume after being cut off mid-paragraph, but some of these don't, and the developer suspects a bug.

This is a limit of Resumable Messages, the Claude API beta (header `resumption-2026-10-08`) that continues a stopped turn with a resumption token. Four kinds of request can pause only directly after a server tool call or a server tool result:

- some requests with `stop_sequences`
- requests with a strict tool
- requests with an output format
- requests to a model that can't continue an incomplete block

A stop in the middle of recipe text is not such a point. The generator should handle the tokenless case, in which `stop_details` holds a `resumption` field of type `unavailable`. Removing the stop sequences won't help if the request also uses a strict tool or an output format.